**Spelling of the deletion option in Python, TypeScript and Go**

*Terse one: name and allowed values for the memory deletion setting on `EnvironmentWorker`, per language?*

For self-hosted Claude Managed Agents workers (beta), the option is `memory_sync_deletions` in Python, `memorySyncDeletions` in TypeScript, and `MemorySyncDeletions` in Go. It accepts three values:

| Value | Go constant |
| --- | --- |
| `"enabled"` (default) | `environments.MemorySyncDeletionsEnabled` |
| `"log_only"` | `environments.MemorySyncDeletionsLogOnly` |
| `"disabled"` | `environments.MemorySyncDeletionsDisabled` |

The setting decides one thing: whether a memory file that the agent deletes in the sandbox is also deleted from the memory store. Uploads of the agent's changes and downloads of the store's changes carry on the same way under all three values.